`usageLimitRequestUrl` and `organizationHelpContact` are two settings that Claude Desktop v20.24353.0 (2027-01-05) added for third-party (3P) deployments. The first is a link to the organization's own page, where users who are at a limit can ask for more. The second names the person or team that users can ask for help, and it was added for deployments without the Enterprise Admin Console. Neither should go into a device profile until all devices are updated.